Code that reads a new agent's effort level should expect a nested value. Take the Claude Managed Agents beta example in which a Python call passes only `model="claude-opus-5-6"` and says nothing about effort or speed. The returned model object reports standard speed as a plain string, `"speed": "standard"`. The medium effort level arrives wrapped in an object: `"effort": {"type": "medium"}`.